A customer-support bot looks up an order, passes the lookup result to Claude, and shows the customer a blank chat bubble. The logs record a successful call with almost no output.

The Claude Messages API sometimes returns an empty response, exactly 2–3 tokens with no content, with `stop_reason: "end_turn"`. That value normally marks a naturally completed response. The empty form typically appears when Claude determines that the assistant turn is already complete, particularly after tool results.

Two common causes are worth checking in the bot's message history. One is a text block added immediately after a tool result. The history then shows user text after every tool result, so Claude ends its turn to follow that pattern. The other is sending Claude's completed response back without adding anything, in which case Claude has already determined it's done and remains done.